Subscribers of a podcast transcription service get their show notes from Claude, and the service's new infrastructure hire has been told to prepare Enterprise Frontier Safeguards (EFS). Her notes are scattered across three documents: one about an agreement to accept, one about a bucket, and one about workspaces. She assumes each topic needs its own instructions.

All three belong to one guide on Claude Platform. For a business whose own customers use Claude through its product, the EFS guide titled "Set up your organization" handles the terms, the bucket, and the workspaces together, so she can merge her notes and follow that guide for each item.

EFS is a beta feature, offered under the company's agreement with Anthropic. A company with no customers of this kind uses "Set up Enterprise Frontier Safeguards on Claude Platform", and one whose customer traffic runs on a different platform begins with "EFS availability".